**Which parts of an agent deployment do you still have to secure?**

Your self-hosted infrastructure, the MCP servers you run and the custom tools you write all need their own protection. So does the scope of every key the agent uses, and the place to narrow that scope is the issuing service. None of these items is covered by the security settings in Claude Managed Agents (beta), which neither secure those components nor restrict what a key is permitted to do.